Deploying a Node.js app to Hostinger from Claude Code can take a single prompt, with the build running on Hostinger. The same holds for a static site, a full WordPress site import, or a WordPress plugin or theme, and Agency Plan deployments cover static and PHP sites. These one-prompt deployments are a key feature of the Hostinger Connector plugin in the Claude plugin marketplace.